**What are the steps to add a Claude Code skill that teaches the testing patterns of just my API package?**

Create a skill folder under the package's own `.claude/skills/` directory:

```bash
mkdir -p packages/api/.claude/skills/api-testing
```

Next, write `SKILL.md` inside it, at `packages/api/.claude/skills/api-testing/SKILL.md`. The file opens with frontmatter holding a `name` and a `description`, and the instructions follow in Markdown:

```markdown
---
name: api-testing
description: Testing patterns for the API package. Use when writing or modifying tests in packages/api/.
---

## Running tests

- All tests: `npm test`
- Watch mode: `npm test -- --watch`

## Patterns

- Use `supertest` for HTTP assertions, not raw fetch
```

Claude reads the name and description when deciding whether the skill applies, so say in the description when to use it. Commit the folder with the package's code so teammates who clone the repository receive it.